Importing from the hosted service isn't possible on a self-hosted Claude Managed Agents server, for resources or for past sessions. The server keeps its own database, which holds nothing at first. A migration therefore has two parts. First, create the agents, skills, vault credentials, and memory stores again on the server. Second, update your client code so that it refers to the IDs of the recreated resources in place of the hosted ones.